**Does every way of authenticating the token refresh need a client secret?**

*I'm validating `mcp_oauth` vault credentials before sending them to Claude Managed Agents, and my schema marks `client_secret` as mandatory. Correct?*

Not for all of them. The `token_endpoint_auth` field, which lives in the credential's `refresh` block, is a union discriminated by `type`, and it accepts three values:

```json
{ "type": "none" }
{ "type": "client_secret_basic", "client_secret": "..." }
{ "type": "client_secret_post", "client_secret": "..." }
```

`"none"` is meant for public OAuth clients, which have no secret, so it is the one shape without `client_secret`. The other two are for confidential clients, and both carry the secret. Have your schema require `client_secret` for `"client_secret_basic"` and `"client_secret_post"` and leave it out for `"none"`.